The NIH/FDA clinical protocol template in the anthropics/healthcare clinical-trial-protocol skill provides customizable example text on documenting consent in Section 10.1.1.2. The consent process is conducted and documented in the source document, including the date, and the form is signed before the participant undergoes any study-specific procedures. Participants receive a copy for their records. They must be informed that participation is voluntary and that they may withdraw at any time, without prejudice, and it is emphasized that declining will not adversely affect the quality of their medical care.